"I'm out for two hours, keep it under fifty dollars" sets two ceilings on latency work for a Claude API application: fifty dollars of spending and two hours of time. Leave out the money and nothing billed happens; the unpaid work gets done and the paid part waits as a single step to approve on return. So that the developer knows which account and endpoint are being used, the credential variable and base URL for the runs are stated. These rules govern an unattended `/claude-api latency-optimize` session.